**`account_session_duration_seconds`**

`account_session_duration_seconds` is an Integer setting in the response of the Claude Compliance API endpoint `GET /v1/compliance/organizations/{organization_id}/settings`. Its value is the number of seconds after which the organization's members must sign in again. Administrators know the same control as "Shortened session length". As with every Integer setting in that response, a null value means no limit or value is in force.

```json
{"type": "integer", "name": "account_session_duration_seconds", "value": 3600}
```

The example above describes a session of 3,600 seconds, or one hour.